A junior associate at a small venture fund spends her mornings switching between browser tabs to learn who started a company and who backed it. She already does most of her writing in Claude and wonders whether the research could happen there too.

Specter is a plugin that fits this need. It appears in the Claude marketplace under the category "Company discovery & research," and its listing says it lets users discover and research companies, founders and investors directly in Claude. The information comes from Specter's proprietary data and live signals. To begin, she opens the Specter listing and selects "Add to Claude." She can then look into all three kinds of subject (the business, the people who founded it and the investors) from within Claude.